A logistics developer, Beatriz, has a working async Rust method that looks up weather warnings. She wants a host such as Claude for Desktop to be able to call it and to know what it does and what it returns.

In `rmcp`, the Rust SDK for the Model Context Protocol (MCP), she turns the method into a tool, a function an LLM can call with user approval, by annotating it with `#[tool(...)]`. The attribute takes a `description` and an `output_schema`:

```rust
#[tool(
    description = "Get weather alerts for a US state.",
    output_schema = schema_for_output::<Vec<Alert>>()
)]
```

This sits directly above `async fn get_alerts`. The call `schema_for_output::<T>()` builds the JSON Schema that the tool advertises for its results, where `T` is the output type. For a tool returning one object, the weather tutorial writes `schema_for_output::<Forecast>()`. Both `Alert` and `Forecast` derive `JsonSchema`.